`recording.stopped` fires over Zoom WebSockets when cloud recording stops, and it covers both a paused recording and one that has ended. In the sample from the partner-built Zoom plugin's WebSockets event reference, `payload.object` has four fields: `id`, `uuid`, `recording_start` and `recording_end`.

```json
{
  "event": "recording.stopped",
  "payload": {
    "account_id": "abcD3ojkdbjfg",
    "object": {
      "id": 1234567890,
      "uuid": "abcdefgh-1234-5678-abcd-1234567890ab",
      "recording_start": "2024-01-25T10:01:00Z",
      "recording_end": "2024-01-25T11:00:00Z"
    }
  }
}
```